`available_on_other_model` is a type that `stop_details.resumption` can have at a refusal when Resumable Messages is enabled on the Claude Messages API (beta header `resumption-2026-10-08`). It belongs to the fallback case, in which another model takes over a turn that was refused. The other types are `available`, which carries a token for resuming, and `unavailable`, and new types can be added. When `stop_reason` is `refusal`, the application should not run that response's tool calls.